Seven platform listings offer unbuffered tool input at stable status: Microsoft Foundry, the Google managed and Anthropic managed forms of Claude Models on Google Cloud, Claude Platform on AWS, Amazon Bedrock (bedrock-runtime), Amazon Bedrock and the Claude API. The feature they share is fine-grained tool streaming, which sends a tool's input as Claude generates it. It also has zero data retention (ZDR) eligibility, subject to restrictions for Covered Models.